**Before I start writing ERP rules for our org in Tres Finance, is there some way to see how the rules we already have are actually behaving?**

Yes, through a presync report. In the TRES Finance plugin for Claude Code, the `tres-erp-rule-suggestions` skill, which guides the creation of ERP accounting rules for crypto organizations, has a Step 1.5 for it. Once the organization's data has been fetched, the skill tells Claude to offer the export. The report shows how the current rules map transactions to accounts, and it surfaces any gaps. You can give a start and end date or ask for an all-time export. The step is optional but recommended, and Claude triggers the export only if you agree.